### Access Transparency and Sealed Safety Data

*Drafting our EFS product page. May I say customers' Sealed Safety Data comes with Access Transparency records? We're on Claude Platform.*

Leave that claim out. On Claude Platform there is currently no Access Transparency record for safety data in a bucket. As a result, the Sealed Safety Data of customers who get Enterprise Frontier Safeguards (EFS) through your platform has no such record, and searching for one will turn up nothing.

For the Access Transparency records that do exist, be accurate about delivery too: they go to your platform's Compliance API Activity Feed rather than straight to your customers.